`$server` holds the name of your server's Deployment during a Kubernetes upgrade of self-hosted Claude Managed Agents. Set it by label, and if the output is empty, check that `kubectl` points to the right cluster:

```bash
server=$(kubectl -n cma-server get deployment -l anthropic.com/role=server -o jsonpath='{.items[*].metadata.name}')
echo "$server"
```

Use the variable to stop your servers last, after the dispatcher and sandbox pods:

```bash
kubectl -n cma-server scale deployment/$server --replicas=0
kubectl -n cma-server wait --for=delete pod -l anthropic.com/role=server --timeout=90s
```